Someone who wants to find court dockets by a party, a judge or a court can run that search from Claude, and the same goes for searching across cases, filings or keywords. The Claude marketplace plugin that offers these six kinds of docket search is Bloomberg Law, whose collection spans federal and state courts and which links Claude to Bloomberg Law MCP.